**Troubleshooting: placeholder text replaced search results that an agent still needed**

**What you see.** A Python agent on the Claude API uses a text editor tool and web search. Late in a session, early search results are gone from what Claude receives, yet your saved messages still contain them.

**Why the saved messages look fine.** Context editing (beta) is applied by the API before Claude gets the prompt. Your application's history remains whole and unaltered, and it needs no syncing with the edited version.

**Cause.** The request enables tool result clearing by type alone, which is valid and leaves all options at their defaults:

```python
betas=["context-management-2025-06-27"],
context_management={"edits": [{"type": "clear_tool_uses_20250919"}]},
```

Past the default trigger of 100,000 input tokens, the oldest tool results are swapped for placeholder text, and three recent tool uses are kept.

**Fix.** Name the tool in `exclude_tools`, a list of tool names shielded from clearing. The call to `client.beta.messages.create(...)` can adjust the other options in the same edit:

```python
context_management={
    "edits": [
        {
            "type": "clear_tool_uses_20250919",
            "trigger": {"type": "input_tokens", "value": 30000},
            "keep": {"type": "tool_uses", "value": 3},
            "clear_at_least": {"type": "input_tokens", "value": 5000},
            "exclude_tools": ["web_search"],
        }
    ]
},
```

Clearing now starts above 30,000 input tokens (`trigger`), leaves three tool uses (`keep`), removes at least 5,000 tokens (the optional `clear_at_least`), and skips `web_search`. Old editor results remain eligible for clearing.